# Admin rollout note: cross-app Claude in Microsoft 365 for Team and Enterprise

Cross-app mode lets Claude read from one Microsoft 365 app and change a file in another. Two admin controls apply to it, and they live in different places.

**Who has the add-ins.** Admins can manage member access to Claude for Excel, Claude for PowerPoint, Claude for Word and Claude for Outlook through the Microsoft 365 Admin Center.

**Who can work across apps.** An organization owner on a Team or Enterprise plan goes to Organization settings, then Products, then Office Agents, and switches "Let Claude work across apps" on or off.

**What members need.** The feature requires a paid Claude plan, and Team and Enterprise both qualify, as do Pro and Max. All four add-ins are installed from Microsoft AppSource. Tell members to open each app and activate its add-in at least once before they use cross-app features.

**What admins can see afterward.** Activity in the Claude for Microsoft 365 add-ins does not appear in Enterprise audit logs, and it is left out of data exports as well. The Compliance API is a separate feature from audit logs and behaves differently. If an Enterprise organization has the Compliance API enabled, add-in sessions are included in it. No additional setup is involved, and the existing Compliance Access Keys apply.